# Where the Linear × Claude Managed Agents Example Lives

Claude Managed Agents is Anthropic's hosted runtime for stateful, tool-using agents. A developer defines an agent and a sandboxed environment once, then runs them in sessions that persist files, tool state and conversation across turns. One of Anthropic's examples for this runtime is a bridge between Linear and Managed Agents, in which a Linear workspace installs an agent.

That example once sat in the anthropics/claude-cookbooks repository under `managed_agents/linear`. It has since moved to the Claude Quickstarts repository, anthropics/claude-quickstarts, where its path is `managed-agents/linear`. The two paths differ by one character: the cookbooks directory uses an underscore and the quickstarts directory uses a hyphen.

The reason for the move is a division of labor between the two repositories. Runnable apps belong in claude-quickstarts, and claude-cookbooks keeps the notebook demos. Because the Linear bridge is a runnable app rather than a notebook, it went to claude-quickstarts.

The README left behind in claude-cookbooks tells people who set up the old version that "The bridge works the same way." It then names four things that changed in the move: the way the agent and environment are defined and created, the route that receives Anthropic's webhooks, the file that holds configuration, and the rule for which Linear workspaces may install the agent.

The earlier code can still be read in the history of claude-cookbooks. Its last version in that repository is at commit `a97b9a2`, under `managed_agents/linear`:

```
https://github.com/anthropics/claude-cookbooks/tree/a97b9a2dc300635f0c26b5e05d0b54bbe0279ee5/managed_agents/linear
```